A logistics company runs Claude Enterprise, and the manager of its dispatch division holds the organization owner role. She is building a nightly script that pulls each member's spend limit into a budget sheet, but she cannot give her new Enterprise Admin API key the permission that the script needs.

Her role is the cause. An Enterprise Admin API key holds scopes, named permissions that determine what the key can do, and two roles have different reach when selecting them. The primary owner can select any scope. An organization owner can select only Compliance API scopes, and only on a key for their own organization.

Her script needs `read:spend_limits`, which belongs to the Spend Limits API and is outside the Compliance API. She therefore has to ask the primary owner. A scope such as `read:compliance_activities` on her own organization's key would have been hers to select.